Blocking every model that would store requests or responses is a late step in preparing an AWS account to give customers zero data retention (ZDR) on Amazon Bedrock, and models get checked ahead of it. An account or project set up for Enterprise Frontier Safeguards needs a word with your Anthropic account team first. One serving Claude Fable shouldn't be changed; contact the team instead, as the setting can block that model. The setting in question is the retention mode, with the value `none`.